**Turning on thinking when it isn't the model's default**

A system prompt such as "Work it out in your thinking first" relies on thinking being active. With `claude-opus-5-6` it is active by default, and the Claude Messages API request needs nothing extra. Moving that prompt to another model means checking its default. Where a Claude 4.6 or later model starts with thinking off, the request has to switch it on by including the `thinking` parameter with the type `adaptive`, written in the JSON body as:

```json
"thinking": {"type": "adaptive"}
```